Telling a refusal apart from an ordinary answer takes one comparison in the Claude Go SDK. A refused Claude API message reports its stop reason as refusal and brings along structured details: a category and an explanation. A handler can branch on the first signal and print the other two:

```go
refused := resp.StopReason == anthropic.StopReasonRefusal
if refused {
    fmt.Println(resp.StopDetails.Category, resp.StopDetails.Explanation)
}
```

The constant to match is `anthropic.StopReasonRefusal`, and the details live under `StopDetails`.